`claude plugin marketplace add <source>` and `claude plugin install <name>@<marketplace>` are the two shell commands that a CLI or SDK maintainer uses to ship a Claude Code plugin alongside their own tool. The first registers a marketplace, which is a JSON catalog listing plugins and where to fetch each one. The second installs the plugin from that catalog by name. The maintainer publishes the plugin in a marketplace first, then has the tool's installer or post-install message run or print the pair in this order:

```bash
claude plugin marketplace add <source>
claude plugin install <name>@<marketplace>
```